**Same target, two starting points: Claude Opus 5.5 and Claude Opus 4.8 agents compared**

Suppose a company has two Messages API agents bound for Claude Opus 5.6. The scheduling agent runs on Claude Opus 5.5, and the data-cleanup agent runs on Claude Opus 4.8. Both pass work between stages by placing a handoff note in a system message that follows tool results, and both use server tools alongside client tools.

| Migration task | Scheduling agent (Claude Opus 5.5) | Cleanup agent (Claude Opus 4.8) |
|---|---|---|
| Add an introductory line to the handoff note | Yes | Yes |
| Check the tool loop | Yes | Yes |
| Try task budgets (beta) | Not a step for this model | Yes |
| Test in development before production | Yes | Yes |

The first two rows depend on how an agent is built, and they hold for any starting model. An introductory line is called for whenever a system message sent after tool results carries a handoff note or a decision. The tool loop, the code that handles tool calls across turns, needs a check whenever server tools and client tools are both in play.

The third row depends on the version. Trying task budgets for agentic work is recommended when the starting model is Claude Opus 4.8, 4.7, 4.6, 4.5 or 4.1, and the feature is still in beta.

The last row has no condition at all. Each agent is exercised against `claude-opus-5-6` in a development environment, and production traffic is redirected only after that. An agent built on Claude Managed Agents follows separate steps for moving to a new model.